**If model lookup breaks, users can always enter a model ID by hand in the Claude Office add-in, right?**

Not always. With an LLM gateway set to `gateway_api_format: anthropic`, sign-in to Claude for M365 stops with an error in two cases.

The first involves the test requests that the add-in sends to the models your gateway lists. If a test request fails for a reason that applies to the whole account, such as a 401 status, a budget limit, or a server error, and no listed model works, sign-in stops.

The second is a failure of the `GET /v1/models` call itself. Sign-in stops there too, and the user can't enter a model ID.

Manual entry is usually offered when that call succeeds but lists no Claude models.